Inheriting a Claude Enterprise MCP tunnel without notes doesn't prevent you from learning how its certificate authority (CA) was provided, because the configuration shows it:

| How the install got its certificates | Helm values | Docker Compose `setup` service |
| --- | --- | --- |
| Setup created the CA | neither `caSecret` nor `serverCertSecret` | `--register-ca` |
| Someone supplied a CA and its key | `caSecret` | `--ca-dir` |
| Someone supplied a server certificate | `serverCertSecret` | no such flag |

The matching row determines which CA replacement procedure the install needs.